# How threshold compaction behaves in the Messages API and in Managed Agents

Threshold compaction is the automatic form of context compaction on Claude Platform. Once a conversation grows large enough, the API replaces older content with a summary partway through an ordinary request. The feature is in beta on select models, and it is eligible for zero data retention, with restrictions that apply to Covered Models.

The two APIs that offer compaction differ in who turns it on.

**Messages API.** Nothing is compacted unless the developer asks for it. A request opts in by listing an edit of type `compact_20260112` in `context_management.edits`, sent with the beta header `compact-2026-01-12`. Summarization begins when input tokens reach the trigger. If no trigger is given, that point is 150,000 tokens. A custom trigger may be lower, but never below 50,000.

```python
import anthropic

client = anthropic.Anthropic()

response = client.beta.messages.create(
    betas=["compact-2026-01-12"],
    model="claude-opus-5-6",
    max_tokens=16000,
    messages=[{"role": "user", "content": "Help me build a website"}],
    context_management={"edits": [{"type": "compact_20260112"}]},
)
```

This Python SDK call sets no trigger, so the 150,000-token default is in force.

**Managed Agents.** There is no opt-in step, because compaction is always on. It compacts the conversation history of a session so that the history fits the context window. Every time this happens, an `agent.thread_context_compacted` event is emitted, and that event is the signal that a compaction took place.

A developer who moves an application from Managed Agents to the Messages API therefore has to add the `compact_20260112` edit explicitly to get automatic summarization.